**I attached a file to a running Managed Agents session in Java and logged the ID that came back. It starts with `sesrsc_`. What is that?**

That string is the ID of the session resource, meaning the attachment itself. When you call the beta method `client.beta().sessions().resources().add(...)` in the Anthropic Java SDK, Claude Managed Agents returns a resource object carrying its own identifier, prefixed `sesrsc_`. You read it with `resource.id()`:

```java
var resource = client.beta().sessions().resources().add(session.id(), ResourceAddParams.builder()
    .betaManagedAgentsFileResourceParams(BetaManagedAgentsFileResourceParams.builder()
        .fileId(file.id())
        .build())
    .build());
System.out.println(resource.id()); // "sesrsc_01ABC..."
```

So you pass in the uploaded file's ID and get back a resource ID. Store the `sesrsc_` value if you plan to detach the file later, since `client.beta().sessions().resources().delete` takes it as its first argument.